**Finding out which plugins a claude.ai sync would skip**

Before connecting a plugin marketplace to claude.ai, a Claude Enterprise admin may want to know if `marketplace.json` is malformed, if synchronization would leave some plugins out and why, or if any plugins carry warnings. For a marketplace in a public GitHub repository, a single report answers all three questions. That report comes from the Plugins API endpoint Validate Plugin Marketplace Repository, at `POST /v1/organizations/plugin_marketplaces/validate_repository`.